**Migration note: moving a forced tool call from Claude Haiku 5.5 to Claude Sonnet 5.6**

An order-tracking bot built on the Claude Messages API ran on `claude-haiku-5-5` and guaranteed a lookup on every turn. It did this through `tool_choice`, the request parameter that governs whether Claude calls a tool:

```json
{
  "tool_choice": { "type": "tool", "name": "track_order" }
}
```

Claude Haiku 5.5 accepts that value and must call `track_order`. Changing only the model ID to `claude-sonnet-5-6` breaks the request, because Claude Sonnet 5.6 answers both forcing types, `tool` and `any`, with a 400 error. Claude Sonnet 5.5, Claude Opus 5.6, Claude Opus 5.5, Claude Fable 5.2, Claude Fable 5.1, Claude Mythos 5.2 and Claude Mythos 5.1 reject them in the same way, so none of these is an escape route.

The migration takes three changes:

1. **Go back to `auto`.** It is the default type, and it leaves the decision to the model.
2. **Move the rule into the prompt.** State when the tool applies, for example: "Whenever the customer mentions an order number, call `track_order` before replying."
3. **Stop assuming that a call happened.** Claude Sonnet 5.6 might reply without using the tool, so the handler searches the response's `content` for a block whose `type` is `tool_use` and needs a branch for when none exists.

If the handler also depends on well-formed arguments, add `"strict": true` to the `track_order` definition. This setting turns on strict tool use, under which every completed call conforms to the tool's `input_schema`, the JSON Schema for its parameters. The check in step 3 stays in place either way.